**Matching hex values to Claude's MCP App tokens**

In light mode `#141413` and in dark mode `#FAF9F5`: among the CSS custom properties that Claude's host client gives to MCP Apps (interactive interfaces in the conversation), this pair belongs to both `color-text-primary` and `color-background-inverse`. White, `#FFFFFF`, which becomes `#30302E` in dark mode, is the background token `color-background-primary`. The pair `#F5F4ED` for light and `#262624` for dark is `color-background-secondary`.

```css
.card { background: var(--color-background-secondary); }
.button { background: var(--color-background-inverse); }
```